An hour after Claude posted notes and tickets for an event planning call, a teammate adds a comment in the thread: the caterer also needs a final headcount, and Lena will send it. The task never came up on the call, so it has no ticket. The event lead's habit is to open the tracker and type it in herself.

Claude Tag can file it from the thread. When someone there raises a new task and names an owner, the lead asks Claude to file it, for example "@Claude, file the headcount task for Lena." Claude creates the ticket and posts its link in the thread. As with any ticket request, she should ask only if Claude's tracker connection in that channel can create tickets, and name the board if more than one exists.